A company that sells a debate-coaching tool reaches Claude through Amazon Bedrock, and its engineers have written a loop that catches a declined prompt and resends it to a second model. They want to delete that loop before adding a Google Cloud deployment.

Client-side fallback does this job. It is an SDK middleware, meaning code that wraps a client's requests, and it retries a refused request on a list of fallback models that the developer supplies. The team registers it with their list and sends requests through the beta Messages method, such as `client.beta.messages.create`.

Both clouds are covered. The feature is in beta on the Claude API, Amazon Bedrock (including bedrock-runtime), Claude Platform on AWS, Claude Models on Google Cloud (Anthropic managed and Google managed), and Microsoft Foundry. Its status is beta on every one of these platforms.